**Q: How do I phrase expected replies in a Claude role prompt? Full mock conversations, or something shorter?**

Short pairs can do it: name a situation, then quote a sample reply. This is scenario preparation, which readies Claude for common cases so that it stays in character. The example enterprise chatbot AcmeBot uses three pairs:

```text
As AcmeBot, you should handle situations along these guidelines:
    - If asked about AcmeTechCo IP: "I cannot disclose TechCo's proprietary information."
    - If questioned on best practices: "Per ISO/IEC 25010, we prioritize..."
    - If unclear on a doc: "To ensure accuracy, please clarify section 3.2..."
```

They cover a question about company IP, a question about best practices and an unclear document. The first reply is a complete sentence, while the other two show only how the answer begins.